A sales development rep wants to reach one prospect by email, phone and social message without writing three versions from scratch. Telling Claude "Draft outreach to [person]" triggers `compose-outreach`, a skill in the Common Room plugin.

The skill drafts three personalized formats: an email, a call script and a LinkedIn message. They are grounded in Common Room signals and in hooks found through web search, and they are tailored to her company's positioning when that information is available.

It can also enroll the contact in the right sequence, with RoomieAI messages that she can review and edit first. Enrollment has a condition: a workspace admin must have turned it on under Settings → OAuth clients → Allowed actions.